Tomás reruns his provisioning script after a small edit, and the step that registers his build system's token signer with Anthropic now comes back with HTTP 409. It had succeeded the day before.

His script calls the Claude API's beta Create Federation Issuer endpoint (`POST /v1/organizations/federation_issuers`), which adds an OIDC issuer for workload identity federation. Each federation issuer has a `name` chosen by the administrator, and that name must be unique within the organization. Yesterday's run already created `github-actions`, so sending the same name again is a duplicate, which returns 409.

If he really wants a second issuer, he needs an unused name. The value is a slug made of lowercase letters, digits and hyphens, from 1 to 255 characters long. `github-actions-2` fits those rules, while `GitHub Actions` does not, because of its capitals and its space.